Picture a job that reads chats through Claude's Compliance API and then deletes some of them. To make sure a leaked read credential cannot delete anything, give the job two credentials. One carries `read:compliance_user_data` for the reading, and the other carries `delete:compliance_user_data` for the deleting. Each is a Compliance Access Key holding no more than its part of the work requires, in line with the guidance to pick the smallest scope set an integration needs.